**I've been modeling parts in Autodesk Fusion for years. Can Claude change a model if I describe what I want, and I take it I need my Fusion subscription for that?**

Yes on both counts. The Autodesk Fusion connector, which links Claude to Fusion, lets you create and modify 3D models in conversation. That covers making a new model as well as changing one, by talking it through with Claude. The condition is the one you guessed: Anthropic's Claude changelog describes the connector as working "with a Fusion subscription," so you need a subscription to use it.